**Q: I mostly run Claude Code in `bypassPermissions` or `acceptEdits`, but I still want a confirmation before `git push`. Possible, and is it airtight?**

It's possible with `permissions.ask`, an array of permission rule strings that any settings file can hold:

```json
{
  "permissions": {
    "ask": ["Bash(git push *)"]
  }
}
```

Matching tool uses prompt you even in modes that would otherwise approve them, including `acceptEdits` and `bypassPermissions`. In `dontAsk` mode there is no prompt; Claude Code denies the matching tool use.

It isn't airtight. A matching tool use can still run unapproved when a `PermissionRequest` hook or a mod allows it. Also, with sandbox auto-allow, sandboxed commands can skip a bare `Bash` ask rule, meaning one written with no specifier.